Claude received two designations from Salesforce in October 2025. Salesforce named it a preferred model for Agentforce 360, and also named it the first model fully contained inside Salesforce's trust boundary. Anthropic's Salesforce case study explains that Claude traffic stays within Salesforce-managed virtual private clouds under the security controls Salesforce already had.